**Reference: where Claude's thinking feature is available**

Thinking lets Claude reason through a problem before it answers. This page lists the platforms and models that offer it.

**Platforms.** The feature has stable status on each of these:

- Claude API
- Amazon Bedrock
- Amazon Bedrock (bedrock-runtime)
- Claude Platform on AWS
- Claude Models on Google Cloud (Anthropic managed)
- Claude Models on Google Cloud (Google managed)
- Microsoft Foundry

**Data retention.** Thinking is eligible for zero data retention (ZDR). Restrictions apply to Covered Models.

**Models.** Twenty model IDs support thinking:

| Family | Model IDs |
|---|---|
| Fable | `claude-fable-5-2`, `claude-fable-5-1`, `claude-fable-5` |
| Mythos | `claude-mythos-5-2`, `claude-mythos-5-1`, `claude-mythos-5`, `claude-mythos-preview` |
| Opus | `claude-opus-5-6`, `claude-opus-5-5`, `claude-opus-5`, `claude-opus-4-8`, `claude-opus-4-7`, `claude-opus-4-6`, `claude-opus-4-5-20251101` |
| Sonnet | `claude-sonnet-5-6`, `claude-sonnet-5-5`, `claude-sonnet-5`, `claude-sonnet-4-6` |
| Haiku | `claude-haiku-5-5`, `claude-haiku-4-5-20251001` |

**Turning it on and off in the Messages API.** Thinking is on by default in the Messages API, with two conditions to keep in mind. First, the off switch is `thinking: {"type": "disabled"}`, and it works only on models that accept that value. Second, there are cases where thinking is off by default, and in those you enable it by setting the `thinking` parameter. A model's presence in the table above tells you that it supports thinking, while its default and its acceptance of `"disabled"` are separate matters.